"Has anyone checked who made this?" asks a graduate student in nutrition science. She has found an add-on for Claude that searches biomedical articles, and she wants to know something about its maker before she adds it.

The add-on is the PubMed plugin in the Claude marketplace, and its listing answers her under the heading "Developer tier", where the value is Verified. The marketplace explains the label this way: "Verified plugins come from developers whose identity Anthropic has verified."

So the tier is a statement about the developer. For the PubMed plugin, Anthropic has verified the identity of the developer that the plugin comes from. A "Learn more" link sits beside the explanation on the listing for anyone who wants further detail about the tier.